Mei Ling Das, a product manager, set up two routines with Claude in Slack. One lives in the team's #launch channel, and the other she created in her own one-to-one direct message with Claude. Her admin announces that the workspace will be disconnected from Claude Tag, Claude's Slack integration, and she wants to know which routine she'll need to recreate.

Where each routine was set up decides the answer. Routines set up in the workspace's channels are deleted with the rest of the workspace's Claude data, along with artifacts published from them, so the #launch routine goes and can't be restored.

Her private routine is different. A routine that a person creates in a one-to-one direct message with Claude belongs to that person's account, and it keeps running after the disconnect.